# Design note: what Claude Code holds back from its settings cache

Claude Code keeps a local copy of the server-managed settings that a Claude for Teams or Claude for Enterprise organization publishes. On launches after the first, that copy applies immediately and a fresh fetch runs in the background. A few cached values wait until the session's fetch confirms the payload, and they keep waiting until a fetch succeeds:

- `modelPricing`
- `managedMcpServers`
- Several categories of variables in the `env` block
- Any removal, repositioning or disabling of the built-in guard by a cached plugin list
- The organization standing of a plugin that only a cached list enables, on machines where an endpoint-managed source lists or enables plugins of its own

**Environment variables.** The fetch that confirms the payload has to be protected from the cache it is checking. A cached proxy, certificate authority, endpoint or credential value could redirect, intercept or re-authenticate that request, so variables such as `HTTPS_PROXY`, `ANTHROPIC_BASE_URL` and `ANTHROPIC_API_KEY` are withheld. The hardening covers the server-fetched cache only. Endpoint-managed settings, deployed through MDM or `managed-settings.json`, aren't affected.

**Plugins.** Before confirmation, a cached `prependPlugins`, `appendPlugins` or `enabledPlugins` value has no power to remove the built-in guard, move it or switch it off. Where an endpoint-managed source lists or enables its own plugins, a plugin enabled only by the cached list is treated as the user's, not the organization's, for the same period.

**Pricing.** While the cached `modelPricing` is on hold, the cost figures in `/usage` and in the status line are shown at list price.